A finance developer, Mei, fires off a slow report request from her MCP client and wants the output held for a while after it finishes, in case her app fetches it late. In SEP-1686 (Tasks), the Model Context Protocol proposal created 2025-10-20, she creates a task by adding the `modelcontextprotocol.io/task` key to the request's `_meta`, with a `taskId` that she generates. She MAY also include `keepAlive`, stating how long after completion she would like the results kept.

```json
{
  "jsonrpc": "2.0",
  "id": 1,
  "method": "some_method",
  "params": {
    "_meta": {
      "modelcontextprotocol.io/task": {
        "taskId": "786512e2-9e0d-44bd-8f29-789f320fe840",
        "keepAlive": 60000
      }
    }
  }
}
```

Here `some_method` stands for the request being wrapped. This shape comes from a historical record of the experimental `2025-11-25` feature; the draft specification moves tasks into the `io.modelcontextprotocol/tasks` extension.